A research programmer finishes a session on a lab workstation and tries to sign out of her terminal coding assistant by typing `/logout`. The command isn't available, and she suspects a broken installation.

Nothing is wrong. Her lab runs Claude Code on Microsoft Foundry, and `/logout` is unavailable in that configuration because authentication is handled through Azure credentials.

Her access comes from one of three places: an API key in `ANTHROPIC_FOUNDRY_API_KEY`, a bearer token in `ANTHROPIC_FOUNDRY_AUTH_TOKEN`, or, when both variables are unset, Microsoft Entra ID through the Azure SDK default credential chain, for example an `az login` session. To understand how Claude Code is authenticating on the workstation, she checks which of those three is in use.